The error text `does not support async tools` comes from the Claude Messages API as a 400 `invalid_request_error`. It means that the request uses async tools (it has the wait tool, a running result, or a late result) while its model lacks support for them. Two fixes exist. You can switch to a model that supports async tools. Or you can stay on the current model, convert each async call into an ordinary call with one final result, and take the wait tool out of `tools`.